**Why a scripted Slack channel setting can end up with a different value**

A script stores instructions for a Slack channel on Monday, and by Tuesday the stored text is different. One explanation is that a person edited the same setting afterward in claude.ai or in Slack. Order in time decides such conflicts, so the newest edit prevails whatever its origin, and a later API write would likewise override the manual one. This is how Claude Tag, Claude's Slack teammate feature, treats changes from its beta Claude Tag API for Claude Enterprise organizations.